`jsonl`, one of the values of the global `--format` flag in the Anthropic CLI (`ant`), is the right choice whenever a script consumes a list or a stream from the Claude API. The reason lies with the alternative: the `yaml` form of lists and streams is not the same across versions, since `ant` 2.17.0 changes it to one YAML list.

```sh
ant beta:agents list --transform '{id,name,model}' --format jsonl
```